The `search` skill in Anthropic's enterprise-search plugin has Claude present a synthesized answer, not a raw list of results, in one of three formats. Factual or decision queries get a direct answer followed by a Sources list. Exploratory queries ("what do we know about X") get a synthesized summary, per-source counts under "Found across", and "Key sources". "Find" queries, which look for a specific thing, use this template:

```
[The thing they're looking for, with direct reference]

Also found:
- [Related items from other sources]
```